**Finding a quoted sentence by character position**

A Claude API citation for a plain-text returns policy reports the numbers 47 and 95 for the quote "Opened blenders can be returned within 15 days. " Counting starts at 0 at the top of the document, so the quote opens at character 47. Its last character is number 94, because the larger number marks the position just beyond the quoted text. In a `char_location` citation the first value is stored in `start_char_index` and the second in `end_char_index`.